Get Project Usage (`GET /v1/organizations/analytics/projects`, a beta Claude API endpoint for Claude Enterprise organizations with a `read:analytics` key) does not serve live numbers. Its data typically becomes available with a 1-day lag, though the delay varies by query. Asking for a date that is too recent produces an error naming the latest available day. Figures that have already been returned may still be revised by a few percent over the following days.